**Q: One confusion test for US, EU and UK marks, or different ones? Asking about `/ip-legal:clearance`.**

Different ones. The trademark skill in Anthropic's claude-for-legal repository says that the likelihood-of-confusion framework is jurisdiction-specific and warns Claude against applying the wrong one.

- **US federal circuits** use multi-factor tests, namely *du Pont*, *Polaroid* and *Sleekcraft*, which cover strength of the mark, similarity, proximity of goods, channels, buyer sophistication, actual confusion and intent.
- **The EU**, under Art. 8(1)(b) EUTMR, uses global appreciation, a holistic assessment of all relevant factors through the eyes of the average consumer.
- **The UK**, under TMA 1994 §5(2), follows the EU global appreciation approach post-Brexit, but its case law is diverging, so the skill says to check for UK-specific decisions.